The system prompts release notes in the Claude Platform documentation publish the system prompt that Claude Fable 5 uses on claude.ai and in the Claude apps. Claude Fable 5 (model ID `claude-fable-5`) was released on June 9, 2026 and is now a legacy model. Its entry sits on the system prompts overview page, at https://platform.claude.com/docs/en/release-notes/system-prompts/overview#claude-fable-5.